**Q: Claude Code's "Not uploading this working tree" error points at a config file that I only load through `includeIf`, and the condition doesn't match this repo. Surely a file that doesn't apply can't be named?**

It can. When Claude Code refuses to upload a local repository for a cloud session or an ultrareview of a branch, the message can name a config file that your git configuration pulls in through an `include` or `includeIf` directive. This holds even when the directive's condition doesn't apply to the repository you're in.

Handle it like any other case of this refusal and apply the fix in the message's final sentence. For `core.ignoreCase`, that means moving the line into the repository's `.git/config` or directly into `~/.gitconfig`, then retrying.